A company wiki tracks every outside feature that a paint-color matching assistant depends on, with columns for release stage and governing terms. The developer has just added a row for keeping Claude's safeguards data in the company's own bucket, and both cells are empty.

The feature is Enterprise Frontier Safeguards (EFS), which a workspace on Claude Platform can use with customer-owned storage in Amazon S3 or Google Cloud Storage. For release stage, the entry is beta. For terms, EFS is available under the organization's agreement with Anthropic. Examples of such an agreement are the Internal use only terms, the Commercial Terms of Service (https://www.anthropic.com/legal/commercial-terms), and the Service Specific Terms (https://www.anthropic.com/legal/service-specific-terms).

Those three are examples, so the developer should record the agreement that her own organization has with Anthropic in the terms column.